The Expert Discernment exercise, part of Claude Academy's AI Fluency Framework Foundations course, aims to show how domain knowledge enhances your ability to assess AI outputs critically. After evaluating Claude's explanations of a topic you know well, you reflect with Claude in the same chat. One of the reflection questions asks how someone without your expertise might struggle to discern the quality of those explanations.